Two groups of people gain from querying a database in everyday words. Staff with no knowledge of SQL syntax can get at their organization's data more easily, and data analysts and scientists can draft query prototypes quickly. The Claude Cookbook labels the first gain accessibility and the second efficiency. The technique behind both is Text to SQL, in which a model turns a natural language question into a SQL query, and the Cookbook's September 23, 2024 guide implements it with Claude, using `claude-sonnet-5-5`.